**Where polled events come from when the source only pushes**

A warehouse's message bus announces each scanned pallet once and keeps no history. Tomasz is writing an MCP server SDK and wonders what to return when a client checks in every so often and asks what happened. His first draft keeps every message in a list that grows forever.

SEP-3415, the MCP Events extension (Final, created 2026-10-05), addresses this in its non-normative SDK guidance. An emit-only event type is one with no check function, fed solely by `server.emit()`. For these, server SDKs SHOULD provide an in-memory ring buffer that retains a bounded window of emitted events for each event type. The bound can be set by time, by count or by both. When a client calls `events/poll`, the request/response delivery mode, on an emit-only event type, the SDK reads the answer from that buffer. Tomasz replaces his unbounded list with one.